**Q: I'm new to education technology and curious about the motive here. Why did Praxis AI decide students needed AI versions of their professors?**

The reasoning comes from Praxis CEO David James Clarke IV, quoted in Anthropic's case study on the company's Claude-powered digital twins of professors. He pointed to overloaded faculty, saying that at many universities professors teach six classes, coach sports teams and have no time for research, while not every student can afford private tutors. Clarke tied that shortage to outcomes: "There's a clear link between a student's access to tutoring and a student's success. Students with tutors graduate faster and get better jobs." He said Praxis wanted to make that level of personalized guidance available to everyone.